The first request of the morning costs more than it used to, notices a developer whose elevator-maintenance assistant begins every prompt with a 100,000-token parts manual. She recently turned on prompt caching, which stores that repeated text for reuse, and she suspects a billing error.

The charge is expected on Claude Opus 4.6, where writing to the cache is priced above ordinary input. Base input is $5 per million tokens (MTok). A 5-minute cache write is $6.25 / MTok, and a 1-hour cache write is $10 / MTok. The saving comes on reads, at $0.50 / MTok.

For her manual, uncached input costs $0.50 per request. A 1-hour write costs $1.00 and each read costs $0.05, so one write plus two reads comes to $1.10 against $1.50 for three uncached requests. These figures belong to Claude Opus 4.6; the cache-read rate differs on other models.